A product manager named Arjun has a connector listed in Claude's catalog with the Community label. His boss wants the checkmark that some other listings have, and Arjun has spent an afternoon hunting for the form to request it.

No such form exists. The checkmark belongs to Verified connectors in the Claude Connectors Directory, and there is no separate application for the Verified label. Submitted servers are approved as Community connectors by default, after an automatic scan for policy compliance. Anthropic may then escalate listings flagged as highly useful to Claude users to Verified review, and that escalation is assessed automatically. Verified review is higher touch and slower than the default path, and reviewers run a functional test of each tool. Arjun can tell his boss that escalation is possible but can't be applied for.